**Q: What does the Claude Security plugin's configuration audit actually list as security mechanisms?**

A: The configuration interaction audit is stage 3 of the attack-surface-analysis skill in the Claude Security plugin for Claude Code. Step 2 tells Claude to list these mechanisms: authentication, authorization, transport security and certificate verification, cryptographic parameter selection, sandboxes and privilege dropping, input validation and strictness modes, resource and rate limits, and audit logging.

Each mechanism gets two records. The first is its enforcement points, meaning the code locations where the check actually executes. The second is the set of protected handlers or resources that the check guards.